Legacy Zero Data Retention (ZDR) is the deciding factor in whether the bucket or the workspace is created first for Enterprise Frontier Safeguards (beta) on Claude Platform on AWS.

| Organization | Created first | **Enterprise Frontier Safeguards** card |
| --- | --- | --- |
| Has a Legacy ZDR arrangement | Bucket | Selected while creating the workspace |
| Has no Legacy ZDR arrangement | Workspace | Left unselected; the bucket is added afterward |